**Deciding whether to run a custom tool call in Managed Agents**

When a Claude Managed Agents session requests a custom tool, which your client executes, the Python streaming loop needs to know what to run and whether it may. The `agent.custom_tool_use` event, read from `client.beta.sessions.events.stream`, answers both. `event.name` and `event.input` give the tool and its arguments. Whether to run it now, get approval first or leave it alone depends on `allow`, `ask` or `deny` in `event.evaluated_permission`.